**Keeping Claude Desktop updates off a direct connection**

Pinning a proxy with `egressProxyUrl` or `egressProxyPacUrl` covers only part of updating Claude Desktop on 3P on a Mac or Windows PC. The pin governs the app's own contact with the update hosts, but the platform's updater obeys the OS proxy settings, so both proxies must permit those hosts. An administrator who wants no direct update traffic has two options: configure the OS proxy on the device, or take over update distribution by using `disableAutoUpdates`.